**`InputRequiredResult` in the MCP sampling flow**

`InputRequiredResult` is the response a Model Context Protocol (MCP) server gives when it needs more information to handle a client's `tools/call` (id 1). In the 2026-07-28 sampling flow it carries a `sampling/createMessage` request with messages and tools. The client obtains the LLM's generation, then replays the request as a new `tools/call` (id 2) that returns the approved response to the server. Sampling, which gives servers LLM access through clients, is deprecated as of protocol version 2026-07-28: new implementations SHOULD NOT adopt it, and existing ones SHOULD migrate to LLM provider APIs.